**Question: SSE, polling, or webhooks for tracking Managed Agents state? I run a plain HTTPS backend and would rather be called than do the calling.**

Webhooks match that preference. With Managed Agents webhooks, Anthropic sends a POST to your HTTPS endpoint when a resource changes state, which spares you from holding a server-sent events (SSE) stream open or polling on a timer. Each delivery is HMAC-signed.

Expect one outbound request to remain. The payload is thin: it holds the event type and resource IDs, and nothing else about the resource. Your handler treats it as a signal and then fetches the current state. In the Python SDK (beta namespace), after verifying with `client.beta.webhooks.unwrap()`:

```python
data = event.data
if data.type == "session.status_idled":
    session = client.beta.sessions.retrieve(data.session_id)
```